An attorney taking over a colleague's investigation wonders whether anyone has asked about the complainant's shift schedule. He needs to know whether the record is silent on the point, and how much of it was checked.

The `investigation-query` skill in Anthropic's employment-legal plugin (the Employment Counsel Plugin, in the claude-for-legal repository) has a rule for this case. When the investigation log contains nothing relevant to the question, Claude is told to say so explicitly, in this form: "I have not seen any information on [topic] in this investigation log ([N] entries reviewed)". Claude is also told to offer to flag the topic as a gap.

He runs `/employment-legal:investigation-query` with the matter name and his question. If the log is silent, the statement names his topic and the number of entries reviewed, and he can accept the offer to flag it.